**If Claude scaffolds a new Zoom Meeting SDK project for Windows using the Zoom plugin, I'll get a CMake build, won't I?**

The skill's instructions say otherwise. In the partner-built Zoom plugin from Anthropic's knowledge-work-plugins repository, the `zoom-meeting-sdk-windows` skill tells Claude not to use CMake when creating new projects. Its wording is: "Always create a native Visual Studio `.sln` + `.vcxproj` project", meaning a Visual Studio solution file plus a C++ project file. The rule sits among the skill's project preferences, which it marks as important and describes as "hard-won preferences from real project experience".